**Questions and Answers: The Counts in the Initiating-Coverage Checklist**

These answers cover the quality checklist of the initiating-coverage skill in the equity-research plugin of Anthropic's anthropics/financial-services GitHub repository.

**How many tabs belong in the XLS financial model?**
It should have 15+. The named tabs are Executive Summary, Assumptions, Historical Financials, Revenue Model, Operating Expenses, Income Statement, Balance Sheet, Cash Flow, Supporting Schedules, DCF Valuation, Comps Analysis, Precedent Transactions, Scenarios, Sensitivity Analysis and Charts.

**What time span and detail does the model need?**
It covers 3-5 historical years plus 5 projected years, FY+1 through FY+5. The balance sheet has 35-45 line items, the cash flow statement 30-40 and the P&L 40-50, with revenue split by product, geography and channel.

**How deep must the report's analysis go?**
It identifies and quantifies 8-12 risks, analyzes 3-5 years of financial trends and gives each executive 300-400 words. A comprehensive business model analysis and a detailed competitive assessment are required too.

**How long is the write-up of assumptions?**
It runs 2,000-3,000 words and documents all assumptions with specific quantification. These include CapEx, working capital, revenue growth by category and geography, and margins with a bridge showing their drivers.

**Where are real counts recorded?**
The closing step, Actual Count Verification, has blanks to fill in before delivery. The DOCX report's page, chart, table and word counts must land within their ranges, while the tab count is phrased as "SHOULD BE 15+". The numbers of historical and projected model years are entered as well.

**What happens when a count falls short?**
The checklist says to stop and add content before delivery.